**My script reads `row.user.email_address` and crashed as soon as I grouped by RBAC group. What changed?**

The `user` field became null. In the List User Activity response (`GET /v1/organizations/analytics/users`, Claude Enterprise plan, `read:analytics` scope), `user` identifies the member a row describes, and it is null on rows aggregated across users, which is what `group_by[]=rbac_group_id` produces. On per-member rows it is an object with three fields: `type`, which is always `user`; `id`, a tagged identifier of the form `user_...`; and `email_address`. Check `user` for null before reading anything inside it.